A log that shrank fails verification outright, and one that stayed the same size must show the root hash you recorded. If your Access Transparency log (beta, Compliance API) grew, an RFC 9162 proof has to connect the saved size and root hash to the new pair. You learn the new size from the latest checkpoint, which the first run fetches from the checkpoint endpoint. Later runs obtain the checkpoint and the proof together in one response by requesting a consistency proof from the tree size they saved.